The `stop_reason` field in an advisor tool result (Claude Messages API, beta) reports why the advisor model's sub-call ended. Both `advisor_result` and `advisor_redacted_result` carry it when `max_tokens` is set on the tool definition, and both omit it otherwise. The value is typically `"end_turn"`, or `"max_tokens"` when the cap is hit. Values match those of the top-level Messages API `stop_reason`. This definition makes the field appear:

```json
{"type": "advisor_20260301", "name": "advisor", "model": "claude-opus-4-8", "max_tokens": 2048}
```